**Q: What if I run `/wrap-up` from launch-your-agent while my agent is mid-run? Or before I've launched anything at all?**

The `wrap-up` skill in anthropics/launch-your-agent handles both cases. If a Claude Managed Agents session still has the status `running`, the skill tells Claude to say so and ask you, using AskUserQuestion, whether to wait for it or wrap with what is done. The choice is left to the founder.

If nothing has been launched yet, Claude wraps the plan only. The rest of the wrap-up steps still apply in that case, but the status is shown as "○ Planned".